Priya maintains a Python agent that had ignored the `CLAUDE.md` file in her repository. After she bumped the SDK version, the agent began picking that file up, and she considered deleting it before every run.

The default changed twice in the Claude Agent SDK for Python. Version 0.1.0 stopped automatically loading filesystem settings, meaning `settings.json`, `CLAUDE.md`, slash commands and subagents. That default lasted only until 0.1.53. From 0.1.53, filesystem settings loaded unless the developer opted out. The opt-out is an empty list for `setting_sources`, the option that names the settings locations to load, and it applies to version 0.1.60 or later:

```python
from claude_agent_sdk import ClaudeAgentOptions

options = ClaudeAgentOptions(setting_sources=[])
```

Priya confirms that she runs 0.1.60 or later, adds the empty list and leaves her file where it is.